A biostatistician reviewing a draft wants to trace a participant's path from first visit to last without reading forty pages. The clinical-trial-protocol skill in Anthropic's anthropics/healthcare repository has Claude produce this as the Schema, Section 1.2, a text-based flow diagram of study progression with a 30-line target. It must show the screening period with its duration (such as "Within 28 days") and key activities. If the study is a randomized controlled trial (RCT), it shows randomization with the allocation ratio, for example 1:1. Each study arm appears with its label, target enrollment, intervention details and treatment duration. Key time points are labeled: Baseline, Week 4, Week 12, End of Treatment and Follow-up visits. The diagram closes with the follow-up period, including duration and key assessments, and the study end.